**What the claude-for-legal shared company profile contains**

The shared company profile in Anthropic's claude-for-legal plugins, stored at `~/.claude/plugins/config/claude-for-legal/company-profile.md`, covers nine items: practice setting, company name, industry, what the company sells, size, jurisdictions, regulators, risk appetite and escalation names. The commercial-legal cold-start-interview skill says these should not be re-asked if the profile exists. Plugin-specific questions, including playbook positions, review framework, house style and supervision model, stay with each plugin.